Halfway through drafting a design review in Claude, a UX lead realizes she needs to know whether yesterday's usability test has finished, what patterns came out of it, and how it stacks up against the test from another project. Switching to a separate dashboard would break her concentration. The TheySaid plugin for Claude, which runs AI usability tests, covers all of this in the chat. It lets users check test status, explore results and themes, compare across projects, and dig into individual responses without leaving the conversation. She can check whether the test is done, look at the recurring themes, set them beside the other project's findings, and open a single response when a theme needs a concrete example for her review.